Responsibility for the way AI gets used rests with the person using it, and the 4D Framework for AI Fluency treats accepting that responsibility as a competency of its own. Its name is Diligence. Claude Academy's AI Fluency for K-12 Educators course presents it as the partner of Delegation (choosing between human and AI work) in the Delegation-Diligence loop, which shapes the higher-level choices about when AI is brought in.